At month's end, a finance analyst named Priyanka has to report what her company paid to promote its mobile racing game. The marketing team advertises on four different platforms, and the marketing lead has one condition for any tool she uses: it must not pause an ad or move money around.

Seametric Mobile Analytics, a plugin in the Claude marketplace, covers this case. Its listing says users can ask Claude about ad spend on Google Ads, Meta, TikTok and Snapchat. Priyanka can ask, for example, about the game's spending on TikTok or on Snapchat. The marketing lead's condition is met by how the plugin is described: it is read-only, and the listing states that Seametric never changes campaigns or budgets. Asking about Meta or Google Ads spend leaves the running campaigns and their budgets as the marketing team set them.